# Decision guide: which way to rerun MCP tunnel setup on Helm or Argo CD

An MCP tunnel install in Claude Enterprise has a setup component, which you rerun only when a step or fix calls for it. Work through these questions to pick the method. Names assume the install is called `mcp-tunnel` and uses `values.yaml`; an install with another name uses that name instead. A research preview tunnel must be on release 3.0.0 or later.

**Is your certificate option your own server certificate?** Then setup doesn't run at all. Deployments made with `kubectl apply` require that option, so setup doesn't run for them.

**Are you about to delete stored state?** Keep the `mcp-tunnel` Secret on Helm and Argo CD, and keep `data/` on Docker Compose. Either can contain a certificate authority (CA) that is already on the tunnel, and setup keeps it.

**Do you deploy with Helm?** Match your situation:

| Situation | Action |
|---|---|
| The first install failed: `helm history mcp-tunnel -n mcp-tunnel` shows only a failed revision 1 | Run `helm uninstall mcp-tunnel -n mcp-tunnel`, then install the chart again. The uninstall leaves the `mcp-tunnel` Secret in place. |
| An upgrade failed | Leave the release installed and rerun the identical `helm upgrade`. |
| Anything else | Leave the release installed and apply the change. If you use your own CA, add `--set setup.force=true` after `-f values.yaml` so that setup runs. |

Only the first row involves uninstalling.

**Do you deploy with Argo CD?** Change the value to `setup.skip: false`, then start a full sync. Teams that use their own CA have a third step, which is returning `setup.skip` to `true` afterward.